A marketplace that is synchronized from Git does not accept a new plugin uploaded through the Claude Enterprise Plugins API, and neither does one that already contains 1,000 plugins. The ways forward are to choose a different marketplace of the `manual` kind or to make the change in the repository. In both situations the create request, `POST /v1/organizations/plugins`, fails with status `400`.